`PROBE_DOMAIN` is an optional `.env` key that sets the domain target for the diagnostic probes of Zoom's Probe SDK. According to the probe-sdk skill reference in the partner-built Zoom plugin for Claude (GitHub repository anthropics/knowledge-work-plugins), its value is usually `zoom.us` or the developer's approved diagnostic domain. The key is an app-level convention that the SDK itself does not require.

```
PROBE_DOMAIN=zoom.us
```